An account executive at a small software firm loses hours to four chores: answering fresh inquiries, copying call notes into the customer database, opening a deal for each booked demo, and checking whether proposals have come back. He wonders whether one add-on for Claude handles all four.

The Claude marketplace listing for the Zapier for Sales plugin names each of these jobs. According to the listing, the plugin can text new leads within minutes, log Plaud, Fathom and Fireflies call notes to the CRM (the customer relationship management system), create deals when a Calendly meeting is booked, and track PandaDoc and Docusign proposals. If his firm records calls in Fathom, books demos in Calendly and sends proposals with PandaDoc, every one of his tools is among those that the listing names.